**How does Anthropic's example prompt for sorting support tickets set up the role and pass in the data?**

The sample ticket-classification prompt on Anthropic's customer support solutions page opens with "You are an AI assistant specialized in classifying customer support tickets." The job it sets is to assign a ticket to the most appropriate category from a predefined list and to give reasoning for that decision. Two inputs arrive as template variables, meaning placeholders that you replace with real content, each wrapped in XML tags:

```
<category_list>
{{CATEGORY_LIST}}
</category_list>

<ticket_content>
{{TICKET_CONTENT}}
</ticket_content>
```

The category list comes first in the prompt, and the text of the ticket to be classified follows it.